Staff at a state transportation agency keep copying ticket text out of their help desk system and pasting it into Claude Desktop to draft replies. Rosa, the agency's tenant administrator, wants Claude to reach the ticketing tool itself.

In Claude for Government, a connector does this job. A connector is a link between Claude and an external service, which can be the agency's own or a vendor's. The service runs a Model Context Protocol (MCP) server, a standard way for a service to publish a set of tools that Claude can call. Tenant administrators and organization owners add the server once, and Claude for Government delivers it to the products they select. Rosa adds the ticketing tool's MCP server and selects the products that should receive it. The same approach lets Claude Desktop and other Claude products reach other systems, such as an internal search service.